# Runbook review: "Turn off SSO for Claude"

An IT team drafted this runbook for a company with a Claude Team plan and a Claude Console organization, both using single sign-on (SSO) through the company's Identity Provider.

```
Goal: let staff log in by email
1. Click "Manage SSO"
2. Danger zone > "Delete connection"
3. Confirm
4. Roll back if anyone complains
```

**Comment on the goal.** Allowing email login doesn't call for deletion. Switching off **Require SSO for Claude** and **Require SSO for Console** makes SSO optional, and users then see both "Continue with SSO" and "Continue with email." Full disconnection is a separate action, so decide which one the team wants.

**Comment on step 1.** If the intent really is disconnection, a step is missing at the top. Both requirement toggles should be turned off first if they are on. Skipping this can block people from signing in until the change takes effect.

**Comment on step 3.** State the confirmation precisely: the administrator types DELETE CONNECTION.

**Comment on step 4.** Remove it. Deleting the connection can't be undone, so no rollback exists.

Revised version for full disconnection:

```
Goal: fully disconnect SSO (irreversible)
1. Turn off "Require SSO for Claude" and "Require SSO for Console" if on
2. Click "Manage SSO"
3. Danger zone > "Delete connection"
4. Type DELETE CONNECTION
```

If the goal stays as originally written, the runbook ends after step 1 of the revised version, and the SSO connection remains in place for anyone who wants to keep using it.